`session.usage` events, the cumulative usage snapshots in Claude Managed Agents, reach a client in two places: the session's events list and the session's Server-Sent Events stream.

```
GET /v1/sessions/{id}/events
GET /v1/sessions/{id}/events/stream
```

Since the event travels on the stream, a listener learns the final cost of the work that reached the session's budget cap with no additional request. The streams of individual child threads omit this event.